A planetarium's show-script assistant was prototyped on `claude-mythos-preview`. Its developer wants to compare the remaining runway of related models and has started noting dates one by one.

The list is shorter than expected, since Claude Fable and Claude Mythos models share tentative retirement dates by version. All six are Active, meaning fully supported and recommended:

| Models | Retirement not sooner than |
| :-- | :-- |
| `claude-fable-5`, `claude-mythos-5` | June 9, 2027 |
| `claude-fable-5-1`, `claude-mythos-5-1` | September 1, 2027 |
| `claude-fable-5-2`, `claude-mythos-5-2` | November 9, 2027 |

The prototype's model is the exception. `claude-mythos-preview` was deprecated on June 9, 2026, and its retirement date is still to be announced. It remains functional but is no longer recommended and is likely less reliable than an Active model, so the assistant should move. These dates apply to Anthropic-operated platforms such as the Claude API.